If a renewal risk audit's red, yellow, and green scores are meant to mean what they mean on the team's forecast call, Claude Cowork needs the team's definitions of those colors. The place to put them is a Cowork project made from the folder holding the renewal files. Building that project also means the scoring rubric and the exec-commitment tracker stay attached.